**Why old Claude Code session files disappear after 30 days**

By default, a conversation transcript, plan file, debug log, or pre-edit snapshot in `~/.claude` lasts 30 days before Claude Code removes it on its own. Orphaned worktrees are cleared on the same schedule. The deletion happens only when Claude Code can safely work out the retention period. You can shorten the period to as little as 1 day, but zero is rejected with a validation error. The setting that holds this number is `cleanupPeriodDays`.